A translation agency's agent produces files named for the wrong language. One script had set a locale variable for French, and a separate script handling German picked it up. On other runs the variable is simply missing.

Both symptoms come from the shell in a cloud environment for Claude Managed Agents with async tools (beta, header `managed-agents-2026-04-01`). All scripts on a thread use that thread's shell, so environment variables and the working directory can persist into the next call, including a call from another script. That persistence is unreliable, because the shell may restart at any moment.

Have each `bash` call establish its own state instead of inheriting it:

```bash
cd /tmp/job-de && TARGET_LANG=de ./build.sh
```

The command then depends on neither a leftover value nor a surviving shell.